**Q: Is there a measured example of what one big tool result does to a long-running Claude agent?**

The Claude Cookbook's cost optimization notebook, published August 9, 2026, measured this on the Claude API with an Opus model. One agent adjudicated three insurance claims in a single conversation, with prompt caching on and no context management. Turn 1 held 13,239 tokens in context. A tool then returned a 5,000-row claims ledger, and turn 2 jumped to 148,483 tokens, an increase of 135,244. Nothing removed the ledger afterward, so context crept from 149,030 tokens on turn 3 to 154,510 on turn 11, through the second and third claims. The eleven turns cost $1.7945 in total.